# Support thread: calling an OAuth-protected MCP server from Rust

**Developer:** My service uses the Anthropic Rust SDK. I want `claude-opus-5-6` to use the tools of a hosted Model Context Protocol (MCP) server, and I can't find a function that converts MCP tools.

**Support:** There is none to find, because client-side MCP helpers don't exist in the Rust SDK. For a remote server's tools, set the `mcp_servers` API parameter. That is the MCP connector, a beta feature of the Messages API with the beta header `mcp-client-2026-11-21`.

**Developer:** Am I settling for the weaker option?

**Support:** Not here. A remote server with a URL, used only for tools, is the case `mcp_servers` is meant for. The helpers in the other SDKs serve local servers, MCP prompts, MCP resources, and apps that need more control over the connection with the base SDK.

**Developer:** The server requires OAuth. Where does the token go?

**Support:** Finish the OAuth flow before calling the API, then set `authorization_token` on the server's definition. Include a matching `mcp_toolset` in `tools`:

```json
{
  "mcp_servers": [
    {
      "type": "url",
      "url": "https://example-server.modelcontextprotocol.io/sse",
      "name": "authenticated-server",
      "authorization_token": "YOUR_ACCESS_TOKEN_HERE"
    }
  ],
  "tools": [
    {"type": "mcp_toolset", "mcp_server_name": "authenticated-server"}
  ]
}
```

Refresh the token as needed. For the flow itself, read the Authorization section of the MCP specification.